An engineer who moved off a hotel-booking project still receives safety alerts from its self-hosted Claude Managed Agents server and wants them to stop.

These messages come from risk detection, which sends email on two occasions: when a daily check finds new high-risk sessions, and when it pauses an agent. To stop receiving them, the engineer asks an administrator to remove his address from `mail.recipients` in the server's settings file and apply the change.

Extra care is needed if his address is the last one. The server doesn't start with an empty recipient list, so deleting the final entry would keep it from coming up. To end all email, the administrator removes the whole `mail` section and applies the change.